C# code that uses Claude's Batch API needs to know where Anthropic's official C# SDK places the types for it. The SDK organizes types by namespace, and the batch types are nested beneath the Messages namespace instead of sitting directly under `Anthropic.Models`. Their full namespace is `Anthropic.Models.Messages.Batches`:

```csharp
using Anthropic.Models.Messages.Batches; // Batch API types
```